**The local Microsoft 365 connector and overwriting labeled files**

The local Microsoft 365 connector in Claude Desktop refuses to overwrite a Word, Excel, PowerPoint, PDF, or MP4 file that Microsoft reports as carrying a Microsoft Purview sensitivity label. The reason is that replacing the content could remove the label. This refusal doesn't depend on label blocking: it applies whether or not an administrator has added a list of blocked labels (`sensitivityLabels`) to the connector's configuration.